**Decision guide: what to do with the standalone copy of a Claude Design project you moved**

Once your project moves to Claude as an artifact, a read-only copy remains in standalone Claude Design until the site closes on December 14, 2026. No one can edit it, chat with Claude in it, upload to it, comment on it, or duplicate it. As its owner, you have four options.

**Leave it alone** if people still need the history. Chats and comments stay readable when the project is opened from the standalone home page; a link to it usually leads to the artifact in Claude instead.

**Download it** if you want the files, particularly any that didn't move. Open the project and click "Export," or "Share" if it's still shared. Choose "Project HTML," found under "More formats" for a slide deck, keep "Project archive" selected, and click "Export." The .zip file contains every file in the project, costs nothing, and doesn't count toward usage limits. Chats and comments aren't in it.

**Narrow its access** if fewer people should see the copy. On Team and Enterprise plans, "Share" lets you remove people, lower their access, or turn off the link. This isn't available for design systems. To add a person, share the artifact in Claude.

**Delete it** only when nothing in it is still needed. The artifact in Claude isn't affected, but everyone's chats and comments in the copy go with it, along with any files that didn't move. Deleting can't be undone, and the project can't be moved to Claude again later.